Links keep appearing in the support chat of a language school's iPhone app, and Lukas has to decide where each one opens. Some point to the chat's own trusted pages, while others lead to outside websites.

The iOS JS bridge patterns for the virtual agent in the Zoom plugin, published in Anthropic's knowledge-work-plugins repository, set out a URL handling policy with three routes:

- `WKNavigationActionPolicyAllow` is for trusted in-app routes.
- `UIApplication.openURL` is for a system-browser policy.
- An in-app browser route is optional, with `SFSafariViewController` given as an example.

Applying this, Lukas allows navigation to trusted routes so they load inside the app, and passes other links to `UIApplication.openURL` when his policy is to use the system browser. Should the school prefer that students stay in the app for those links, he can add the optional in-app browser.